**Removing an RBAC group's Claude Code managed settings**

If a group's Claude Code managed settings are no longer wanted, they are removed with a DELETE request to /v1/organizations/claude_code/managed_settings/rbac_groups/{rbac_group_id}, where `rbac_group_id` identifies the RBAC (role-based access control) group. The response arrives as a `BetaDeletedClaudeCodeRBACGroupManagedSettings`. The Anthropic Python SDK offers this beta operation as `delete` on the `rbac_groups` resource of `client.beta.organization.claude_code.managed_settings`.

```python
groups = client.beta.organization.claude_code.managed_settings.rbac_groups
result = groups.delete(rbac_group_id)
```